A bowling alley's league manager reports two different problems with two desktop agents built on Claude's computer use tool. The first opens the wrong team's Edit button, one of a dozen that look alike. The second is sloppy everywhere, on every screen.

These symptoms have separate causes. A click on an entirely wrong element usually traces back to an ambiguous instruction or to visually similar elements nearby. Positional prompts help, meaning instructions that say where the element is and what it looks like, such as "the blue Submit button in the bottom-right". Breaking the interaction into smaller steps helps as well, for example finding the team's row first and clicking its button second.

Accuracy that is consistently poor points to a resolution that is too low. For the second agent, 1280x720 is the baseline to try.